`storage`, `cmek` and `human_review_exemption` are the three features that a platform polls for a customer who applies directly to Anthropic for Enterprise Frontier Safeguards (EFS). The platform retrieves the user profile on a schedule, shown here in the Python SDK for the Claude API:

```python
client = anthropic.Anthropic()

profile = client.user_profiles.retrieve(profile_id)
```

All three statuses become `active` after Anthropic approves the customer and the customer accepts the EFS terms in the Verification Portal. A decline might not show in the response, so the platform asks the customer where the application stands.